# Troubleshooting: a Claude Code idle notice never arrived

**Symptom.** You asked Claude to tell you when another Claude Code session finished. Claude requests this with the `notify_when_idle` input of `SendMessage`, which asks for one notice when the watched session next goes idle or exits. No notice has shown up.

**Check the versions.** Idle notices need Claude Code v2.1.236 or later in the asking session and in the watched session.

**Check whether the session is really idle.** Idle has a narrow meaning: the session completed a turn and nothing is queued behind it.

**Check the target.** Subscriptions work only from the Claude in your main conversation, and only toward your own sessions on this machine. A request aimed at a teammate, a subagent, or a session beyond this machine makes Claude Code refuse the entire call. Any message attached to that call is refused along with it, so don't assume the text went through.

**Check for `refuse`.** Inbound controls are the rules a session applies to incoming cross-session messages, and they govern notices too. With `refuse` on either side, nothing arrives:

| Session set to `refuse` | Result |
| :- | :- |
| Watched session | It drops the request, neither recording nor answering it, and the subscription expires unanswered after 12 hours. |
| Asking session | It never subscribes. |

**Check the clock.** A subscription lasts 12 hours. When that time passes with no notice, Claude Code drops the subscription and informs Claude, so that Claude stops waiting.